Amara has collected a spreadsheet of wrong answers from her company's AI data assistant and wants a few categories to sort them into before proposing fixes.

Anthropic's June 3, 2026 article on self-service data analytics with Claude offers three, which its authors say account for an overwhelming majority of inaccurate responses from analytics agents:

1. Concept-to-entity ambiguity: the data model has many viable options, and the agent cannot choose the fields that best answer the question.
2. Data staleness: sources, business definitions and schemas change, so assets and agent knowledge go stale and return subtly wrong answers.
3. Retrieval failure: the right information may exist and be properly annotated, but the agent doesn't find it in a vast search space.

Each layer of Anthropic's agentic data stack exists primarily to attack one or more of these three.